**Fields of a `RefreshMcpToolsOutput` entry**

`RefreshMcpToolsOutput` is the array that the `RefreshMcpTools` tool returns in the TypeScript Agent SDK, with one object per MCP (Model Context Protocol) server. Each object names its `server` and gives a `status`. Four fields are optional: `toolCount` for the tools now available from that server, `added` and `removed` for the tool names the refresh added or removed, and `error` for why the refresh failed or the server was unavailable.

```typescript
type RefreshMcpToolsOutput = Array<{
  server: string;
  status: "refreshed" | "error" | "not_connected";
  toolCount?: number;
  added?: string[];
  removed?: string[];
  error?: string;
}>;
```